**Reading a skill's display name and latest version ID from the Claude API**

A developer who needs a skill's display name or the ID of its latest version can find both in the response to `GET /v1/skills/{skill_id}`. In the example 200 response they appear as `display_name` and `latest_version_id`, next to `id`, `type`, `source`, `created_at` and `updated_at`. The object that carries these fields is a `BetaSkill`, and the beta endpoint that returns it is Get Skill.